Nuro was running Claude Code auto mode across its research and engineering orgs, according to an Anthropic article dated August 7, 2026. Auto mode is a permission mode that sends each tool call through a classifier aimed at blocking irreversible or destructive actions, or actions aimed outside the user's environment, instead of prompting the user. Nuro used it to power overnight research agents. Those agents hill-climb evaluation metrics and return finished pull requests (PRs) for review by morning.